When a Zoom meeting begins, the Team Chat bot in the Zoom plugin's webhook example posts an announcement with a button attached. The announcement text, a `message` element, takes the meeting's name from `payload.object.topic`. The button lives in an `actions` element, is labeled "Join Now," uses the `Primary` style, and builds its value from the meeting's `payload.object.id`:

```javascript
{ text: 'Join Now', value: `join_${payload.object.id}`, style: 'Primary' }
```

Both elements make up the `body` passed to `sendChatbotMessage(channelJid, accountId, {...})`, which runs on the `meeting.started` event. The example belongs to the plugin's LLM-powered Team Chat bot use case in anthropics/knowledge-work-plugins on GitHub.